Content classification is one of the jobs that structured outputs handles on Claude Platform. Structured outputs makes Claude's response follow a JSON schema sent with the request, so a classification arrives as JSON that matches the schema. Application code can then act on the categories it receives. Customer feedback is a typical input: a remark such as "Great product, but the delivery was slow." can be sent to `claude-opus-5-6` with a schema asking for its category, confidence score, tags and sentiment.